**Q: My plan for Claude Models on Google Cloud (Anthropic managed) is one Google Cloud project, a "mobile" workspace and a "data" workspace, with each team locked to its own. Sound right?**

That plan won't keep the teams apart. In Claude Models on Google Cloud (Anthropic managed), IAM roles are granted on the project, so a role applies to every workspace in it. A mobile developer with `roles/claude.user` would hold that role in the "data" workspace too.

For separate access, give each team its own Google Cloud project. Every project has its own Anthropic organization, so repeat setup in each one starting from step 2, which is enabling `claude.googleapis.com` and `anthropic-managed-claude.cloudpartnerservices.goog`, and continue through the remaining steps.